**Redundant or rejected: it depends on the lifetime**

A helper function may tag the newest content block for caching while a shared client wrapper also enables caching for the whole request. On the Claude API, both then target the last block. When they ask for the same lifetime, for instance 5 minutes each, the request-level setting has no effect. When one asks for 5 minutes and the other for 1 hour, the result is a 400 error. The deciding value is the TTL of the explicit `cache_control` marker compared with that of the top-level `cache_control` field.

```json
messages[-1].content[-1].cache_control = {"type": "ephemeral"}
```